# Lab Session: Send a Cached Prompt to Claude and Read the Usage Fields

This lab uses cURL and `jq` to try prompt caching on the Claude Messages API. Prompt caching is requested with a `cache_control` marker, which goes on the last block of the stable prefix, meaning the opening part of the prompt that stays the same between requests.

**Step 1: send the request.** Replace the placeholder with your own long system prompt. The URL and the three headers are the ones that a basic message request uses.

```bash
response=$(curl -s https://api.anthropic.com/v1/messages \
  -H "Content-Type: application/json" \
  -H "x-api-key: $ANTHROPIC_API_KEY" \
  -H "anthropic-version: 2026-10-21" \
  -d '{
    "model": "claude-opus-5-6",
    "max_tokens": 16000,
    "system": [
      {"type": "text", "text": "<large shared prompt...>", "cache_control": {"type": "ephemeral"}}
    ],
    "messages": [{"role": "user", "content": "Summarize the key points"}]
  }')
```

**Step 2: study the body.** Here `system` is an array of text blocks. The marker is a field inside the block, next to `type` and `text`, and its value is `{"type": "ephemeral"}`.

**Step 3: read the evidence.** Two fields in the response's `usage` object are how cache hits are verified:

```bash
echo "$response" | jq -r '.usage.cache_creation_input_tokens'
echo "$response" | jq -r '.usage.cache_read_input_tokens'
```

Run steps 1 and 3 again with the system text unchanged, and compare the two pairs of numbers.

**Step 4: ask for a 1-hour TTL.** The TTL (time to live) is set inside the marker. Keep `type` as it is and add one key:

```json
"cache_control": {"type": "ephemeral", "ttl": "1h"}
```

Repeat step 3 after the edit, because `cache_creation_input_tokens` and `cache_read_input_tokens` remain the fields to check.